An investor reviewing a health startup's pitch assumes that people with long-term conditions are a small niche, partly because he rarely notices anyone who looks sick. He asks why a founder would build only for them.

Marshall Gould, co-founder and CEO of Juno, an AI health assistant that runs on Claude, disputes that assumption. "A lot of people treat this as a minority community, when in fact one in three adults live with a chronic condition," he said. He also addressed why the group is hard to see: "The reality is many people with a chronic condition look fine on the outside, but it's just a mask for trying to live a normal life." Gould and his co-founder both live with chronic conditions, and while earning a master's in genomic medicine at Oxford, Gould researched how people with chronic illness use social media.